**Q: Our security lead wants a record of what we submitted to Anthropic's Cyber Verification Program. Do I have to screenshot every screen, or is there an export?**

No screenshots are needed. The Cyber Verification Program (CVP), which lets verified security professionals use Claude Mythos, Opus, and Sonnet models for advanced security work with fewer interruptions from cyber safeguards, offers a download. Open the program page in the Verification Portal and download your application as a PDF. The download covers both the application and the terms, so your security lead gets a copy of what you submitted along with the program terms.